A company hoping to manage its Claude and Claude Console organizations through different Identity Providers (IdPs) under a single parent organization, the entity holding shared single sign-on settings, will usually find that this isn't allowed. By default a parent connects to just one IdP, which all of its linked organizations have to use. Getting past the one-IdP rule takes two things together: the parent must have a Claude Enterprise organization or an eligible Claude Platform organization, and it must be enrolled in Centralized Management.